**The MCP Registry's HTTP verification request**

HTTP authentication for the official MCP Registry (in preview) proves control of a domain through a hosted file. When `mcp-publisher login http` runs, the Registry retrieves that file with a plain HTTPS request:

```text
GET https://<domain>/.well-known/mcp-registry-auth
Accept: text/plain
User-Agent: mcp-registry/1.0
```

The two headers shown are sent with the request: `Accept` asks for plain text, and `User-Agent` identifies the Registry. A timeout of 10 seconds applies to the whole request.